A marketing analyst has Claude Code build an interactive report as a single page with its charts and data embedded. The page came to about 20 MiB, and on older versions he had to cut months of data before it could be published.

The Artifact tool, which Claude uses to publish pages and files, now accepts that size. Claude Code 2.1.348, released December 15, 2026, raised its limit to 23 MiB for both pages and files. Before that release the limits were:

- 16 MiB for pages and text files
- 15 MiB for other files

On 2.1.348 or later he can ask Claude to publish the full 20 MiB report without trimming it. A page or file larger than 23 MiB still exceeds the limit and must be reduced first.